**Self-test: four short questions on Claude Managed Agents tools**

These questions concern Claude Managed Agents, which is in beta (header `managed-agents-2026-04-01`). A session is the stateful resource in which an agent uses its tools, and the sandbox holds the filesystem that the file tools work on.

1. An agent has to list the files whose names match a pattern, then find lines that match a regular expression. Which built-in tools do these two jobs?
2. One tool call returns 40,000 characters and another returns 250,000. Which result is handled differently, and how?
3. A session uses async tools. Where do the agent's tool calls come from, and is the shell limited to one script?
4. A session finished last month and nobody has touched it. Is its transcript gone?

**Answers**

1. The `glob` tool does fast file matching with glob patterns, and `grep` searches text with regex patterns. Both are separate from `web_search`, which looks for information on the web.
2. The second one. Output beyond 100,000 characters, roughly 25,000 tokens, is written to a sandbox file automatically. The model gets a truncated preview together with the path, and the complete content can be read from that file. The 40,000-character result is below the threshold.
3. With async tools, the agent calls its tools from scripts. Several scripts can use the shell.
4. No. Transcripts persist until you delete them. Managed Agents is not eligible for zero data retention (ZDR), apart from self-hosted Managed Agents under Legacy ZDR.